**Two remedies when a Zoom domain is blocked**

Ad blockers and certain environments can get in the way of a page that loads the Zoom Video SDK by script tag. The partner-built Zoom plugin in anthropics/knowledge-work-plugins names two responses in the CDN version of its session join example: put the domain on an allowlist, or rely on a fallback strategy that is permitted. The example's own page takes the SDK from the path `js/zoom-video-sdk.min.js`. The domain that the plugin says may be blocked is source.zoom.us.